**I assumed AdWhispr Ads & Marketing Agent only hooks into Facebook and Google. Is that the whole list?**

No, the list is longer. According to its Claude marketplace listing, the AdWhispr Ads & Marketing Agent plugin connects the user's own accounts on six platforms: Meta (meaning Facebook and Instagram), Google, TikTok, X, ChatGPT Ads and LinkedIn. From those connected accounts, the listing says, you get real spend, clicks and conversions. One capability is tied to a single channel: keyword-level diagnostics are described for Google Search.